**Compliance is the reason old pins get no exemption**

Workspaces depend on geography pins for compliance, and Claude Managed Agents therefore gives an existing pin no protection once the workspace stops allowing its value. Having passed validation earlier does not count. Running sessions with the disallowed pin refuse further turns, and the agent can't start new sessions. The pin in question is `inference_geo` in the `model` object, and the workspace allowlist whose narrowing triggers this is `allowed_inference_geos`.